**Q: Can Anthropic give us the complete list of hosts for playing videos on slides in Claude Desktop?**

Only part of it. To play videos on slides in Claude Desktop 20.3155.0 or later on third-party (3P), with `artifactsEnabled` set to `true`, devices need these four hosts allowed on the perimeter firewall:

* `www.youtube-nocookie.com`
* `player.vimeo.com`
* `www.loom.com`
* `drive.google.com`

Devices must also reach the hosts from which each of these sites serves its videos. The sites themselves choose those video hosts, and Anthropic has no list of them.